**Deleting or archiving a beta vault from Go**

A vault can be deleted or archived, and the two actions are separate requests. Archiving is a POST to /v1/vaults/{vault_id}/archive whose response is the regular vault type, `*anthropic.BetaManagedAgentsVault`. Deletion is a DELETE on /v1/vaults/{vault_id} whose response has a distinct type, `*anthropic.BetaManagedAgentsDeletedVault`. Go programs using the Anthropic Go SDK call the beta methods `client.Beta.Vaults.Archive` and `client.Beta.Vaults.Delete` for them.

```go
client.Beta.Vaults.Archive(ctx context.Context, vaultID string, body anthropic.BetaVaultArchiveParams) (*anthropic.BetaManagedAgentsVault, error)
client.Beta.Vaults.Delete(ctx context.Context, vaultID string, body anthropic.BetaVaultDeleteParams) (*anthropic.BetaManagedAgentsDeletedVault, error)
```